**Health check endpoint and secrets in the `build-mcp-server` checklist**

The `build-mcp-server` skill, part of Anthropic's `mcp-server-dev` plugin, includes two operational items in its deployment checklist for remote streamable-HTTP MCP servers. The first asks for a health check endpoint that is separate from `/mcp`, the path that handles MCP requests, and gives the reason as "hosts poll it". The second says that secrets come from environment variables and are never hardcoded.